**Q: I just created a matter with the ai-governance-legal plugin's `new` subcommand. I'm automatically working inside it now, aren't I?**

Not yet. The matter-workspace skill in Anthropic's claude-for-legal repository tells Claude not to switch to a new matter automatically. Once the intake interview finishes, `new <slug>` writes `matters/<slug>/matter.md`, seeds `history.md` with a single "Opened" entry and creates an empty `notes.md`. Claude is then told to ask whether you want to switch, in these words: "Want to switch to `<slug>` now?" The question comes with the command that makes the new matter active:

```
/ai-governance-legal:matter-workspace switch <slug>
```